A subscription comes first in the setup order, ahead of enabling services or creating the Anthropic organization. After completing the purchase, you return to the same listing, where the **Manage on Console** button takes you over to the Claude page in the Google Cloud console. The subscription is bought in Google Cloud Marketplace at https://console.cloud.google.com/marketplace, and the listing to look for is named **Claude Models on Google Cloud (Anthropic managed)**.